Voyage AI embeddings are normalized to length 1, and they can be compared with dot-product similarity, cosine similarity, or Euclidean distance. Unit length has two consequences. Cosine similarity and dot-product similarity are equivalent, with the dot product being quicker to compute. Cosine similarity and Euclidean distance also rank results identically. This Python example with the `voyageai` package and NumPy therefore uses a plain dot product:

```python
import numpy as np
import voyageai

vo = voyageai.Client()
documents = ["Sample text 1", "Sample text 2"]
doc_embds = vo.embed(documents, model="voyage-4", input_type="document").embeddings
query_embd = vo.embed(["Sample query"], model="voyage-4", input_type="query").embeddings[0]
similarities = np.dot(doc_embds, query_embd)
```